The `ant` CLI needs to be version 2.18.0 or newer for the file-based `ant apply` setup of Claude Managed Agents. Check the installed version with:

```sh
ant --version
```

On Claude Platform on AWS, setting `AWS_REGION` and `ANTHROPIC_AWS_WORKSPACE_ID` takes the place of `ant auth login`. If the CLI is declined or cannot be installed, the SDK fallback is a one-time setup: call `environments.create()`, then `agents.create()`, and save the resulting IDs.